A held-out score, in the `/claude-api hillclimb` workflow for improving a Claude-powered app against a fixed eval, is a score computed on cases whose transcripts the analyzer never opened. The analyzer is the step that reads transcripts and proposes changes, and it will by design repair the particular cases it sees. Only the held-out score should be reported as the result. Producing one means splitting the prompt set. How the split is carved depends on the number of cases, and the guidance is to choose the lightest structure that still gives a held-out number worth trusting.